# Pull request comments: a model picker for a desktop automation feature

The change lets an administrator choose which Claude model drives the computer use tool, the feature through which Claude takes screenshots and controls mouse and keyboard. The submitted Python code is:

```python
MODELS = ["claude-opus-5-5", "claude-opus-4-7", "claude-sonnet-4-6"]
COMPUTER_TOOL_TYPE = "computer_20251124"  # same for every model
```

**Comment 1 (blocking).** One tool version cannot serve these three models. Claude Opus 5.5 on the Claude API takes only the `computer_toolset_20260801` toolset and returns a 400 error for earlier versions, and some other models behave the same way. The `computer_20251124` code path, like one for `computer_20250124`, can be migrated to the toolset.

**Comment 2 (blocking).** Flipping the constant to the toolset breaks the other two. Claude Opus 4.7 and Claude Sonnet 4.6, along with Claude Opus 4.6 and Claude Opus 4.5, reach computer use solely through `computer_20251124`, which needs a beta header. The headers listed for the tool are `computer-use-2025-11-24` and `computer-use-2025-01-24`. Store the tool version per model.

**Comment 3 (suggestion).** Validate future additions against the models listed as supporting computer use.

- Claude 5 generation: `claude-opus-5-6`, `claude-opus-5-5`, `claude-opus-5`, `claude-sonnet-5-6`, `claude-sonnet-5-5`, `claude-sonnet-5`, `claude-haiku-5-5`, `claude-fable-5-2`, `claude-fable-5-1`, `claude-fable-5`, `claude-mythos-5-2`, `claude-mythos-5-1`, `claude-mythos-5`.
- Claude 4 generation: `claude-haiku-4-5-20251001`, `claude-sonnet-4-6`, `claude-opus-4-5-20251101`, `claude-opus-4-6`, `claude-opus-4-7`, `claude-opus-4-8`.

**Comment 4.** Membership in those lists shows that a model supports computer use in some form. The tool version that it accepts varies, so confirm the version before adding an ID to the picker.